**Thread message and thread creation events**

`BetaManagedAgentsAgentThreadMessageReceivedEvent` is a delivery event in a Managed Agents session (beta Claude API), written to the target thread's input stream when an agent-to-agent message arrives. Its counterpart, `BetaManagedAgentsAgentThreadMessageSentEvent`, is an observability event emitted to the sender's output stream when such a message is sent. A third event, `BetaManagedAgentsSessionThreadCreatedEvent`, is emitted when a child thread is created. It is written to the parent thread's output stream so that clients observing the session see the creation.